**Diagnosing a rejected budget value**

After a 400 error on a Claude Managed Agents (beta) budget, work through four questions. Does the figure contain a decimal point, as `"25.00"` does? Twenty-five dollars is written `"2500"`, in whole cents. Is it greater than zero? Is the currency `USD`? Does the cap exceed the list cost, meaning spend at public list rates, that the session has consumed so far? A value equal to that cost also fails. These checks apply to `amount` and `currency` inside `max_list_cost`.